**Q: "Closed" sounds absolute. How can a sandbox in self-hosted Claude Managed Agents on Kubernetes do any work if it can't talk to anything?**

It can still talk to your servers and to the dispatcher, the component that gives each session its sandbox pod. Those two are reachable under every `egress.mode`. The modes differ in what comes on top:

- `closed` adds nothing and provides no DNS server. Commands such as `pip install` and `curl` to a website fail.
- `gateway` adds the hosts that you list, reached through the egress gateway.
- `publicInternet` adds a DNS server and the public internet. Code in the sandbox can then send out any data that it can read.